Anthropic's marketing legal review Slack channel is where the company's marketers request legal review, which they do by posting a link to the document. Claude Tag, which brings Claude into chat tools like Slack, works in that channel under specific rules and instructions. Those were set up by Molly Villagra, a product counsel on the legal team who has no engineering background, according to Anthropic's August 28, 2026 post.